User accounts, hosting, security and privacy rules that decide who sees what all come included, according to Bubble's listing in the Claude marketplace. The reason the listing gives is where the app runs: on Bubble's own platform, which removes the need to configure a database, login system or host separately. This applies to apps that Claude builds through the Bubble MCP, the beta connection between Claude and Bubble.